`block.input` is checked in a fixed order by `handle_bash_block` in Anthropic's orchestration mode example (Claude API, Python SDK, `claude-opus-5-6`): `restart` first, then `command`, which must be a non-empty string.

```python
def handle_bash_block(block) -> tuple[str, bool]:
    if block.input.get("restart") is True:
        return "Shell restarted.", False
    command = block.input.get("command")
    if not isinstance(command, str) or not command:
        return "bash error: no command was provided.", True
    return run_bash(command)
```

`run_bash` starts a fresh, unsandboxed subshell per call instead of the persistent session the `bash_20250124` contract describes. Production agents should use a long-lived shell so working directory, environment and `restart` behave as documented.